**Q: Engineering update format in Anthropic's stakeholder-update skill?**

The engineering template in this Product Management plugin skill has five headed parts. Shipped lists features or fixes with a link to the PR (pull request) or ticket. In progress gives each item's owner, expected completion and any blockers. Decisions holds two kinds of entry: those already made, with a rationale and a link to an ADR (architecture decision record) if one exists, and those still needed, with context, options and a recommendation.

```
Decisions:
- [Decision made]: [Rationale]. [Link to ADR if exists].
- [Decision needed]: [Context]. [Options]. [Recommendation].
```

Priority changes states what changed and why, and Coming up lists the next items with context on why they are next.